While hunting a crash, a support engineer named Darnell asked Claude Code to go through an enormous server log. Claude's script tried to read a huge span of lines in one go and was refused.

The refusal comes from Code Mode, in which Claude's scripts make tool calls such as file reads. Claude Code 2.1.329 (November 19, 2026) changed Code Mode to refuse a script's read of a line range over 256 MiB, because such a read could use gigabytes of memory. Darnell can ask Claude to read the log in smaller ranges, each within that size. The release also fixed reads of very long lines timing out.

A second change loosened a restriction. Code Mode used to refuse a script that declares its own `log`, `preview` or `sleep`, and from 2.1.329 it runs such a script.